Get RBAC Group Claude Code Managed Settings, a beta Claude API endpoint for Claude Enterprise organizations only, can be called with curl to read one RBAC Group's Claude Code managed settings:

```bash
curl https://api.anthropic.com/v1/organizations/claude_code/managed_settings/rbac_groups/$RBAC_GROUP_ID \
    -H 'anthropic-version: 2026-10-21' \
    -H 'anthropic-beta: ce-claude-code-managed-settings-2026-10-06' \
    -H "Authorization: Bearer $ANTHROPIC_API_KEY"
```

Here `$RBAC_GROUP_ID` is the group's ID, prefixed `rbac_group_`. `$ANTHROPIC_API_KEY` must be an organization-level Admin API key that has the `read:claude_code_managed_settings` scope.